Explicit feature requests are a prompting practice for current Claude models, including Claude 4.6 and later models and Claude Haiku 4.5. The practice is to name the specific features you want directly in the prompt, with animations and interactive elements as the typical cases. When updating a prompt written for an earlier Claude generation, add a direct request for each such feature that the result should include.